# How to Diagnose a Zoom UI Toolkit Session That Doesn't Join

These steps follow "Common Issues", the quick-diagnostics page for the Zoom Video SDK UI Toolkit (Web). That page belongs to the ui-toolkit skill of the Zoom plugin, a partner-built Claude plugin found in the GitHub repository anthropics/knowledge-work-plugins. A JWT is a JSON Web Token, and the toolkit's one is called `videoSDKJWT`.

**Step 1: Capture the error.** The toolkit's callbacks surface join errors, and the page advises logging them.

**Step 2: Go through the four common causes that the page lists.**

1. The `videoSDKJWT` is missing or invalid.
2. The JWT has expired.
3. The app is using Meeting SDK credentials or a Meeting SDK signature where Video SDK credentials and a JWT are needed.
4. The session name or passcode does not match.

**Step 3: Review how the token is produced.** The page gives three instructions about the JWT. Generate it server-side. Keep its TTL, or time to live, short. Check for clock skew, which is a difference between the times shown by the clocks of the systems involved.

Three of the four listed causes concern the token or the credentials behind it, and one concerns the session details. A developer who has confirmed that the JWT is present, valid, unexpired and based on Video SDK credentials still has the session name and passcode left to compare. A short TTL is what the page recommends even though expiry is on its list of causes, so the token's age is worth checking whenever a join fails.